`stream.isSupportHDVideo()` is a Zoom Video SDK for Web method that checks whether HD video is supported on the current device. The video-rendering guide in the Zoom plugin for Claude uses it as a condition before attaching video at `VideoQuality.Video_1080P`, the Full HD level, which also requires webrtc mode to be enabled at initialization.

```javascript
// Check if HD is supported on this device
if (stream.isSupportHDVideo()) {
  const hdElement = await stream.attachVideo(userId, VideoQuality.Video_1080P);
}
```